A freelance developer, Tomasz, maintains a webinar tool for a trade association. Attendees press the button to present their screen even when the organiser has limited presenting to herself, and he wants the app to find this out before it tries.

His tool runs on the Zoom Video SDK for Web, where the Zoom plugin's screen share guide advises checking privileges first: use `getSharePrivilege()` and `isShareLocked()` before attempting to share. The check matters because the host controls who may share. Through `setSharePrivilege`, a host chooses `SharePrivilege.Unlocked` (anyone can share), `SharePrivilege.Locked` (only the host can) or `SharePrivilege.OneParticipant` (one at a time). The host can also call `lockShare(true)` to keep sharing host-only.

Tomasz reads the current setting from the media stream:

```javascript
const stream = client.getMediaStream();
const privilege = stream.getSharePrivilege();
```

He looks at that value and at `isShareLocked()` before his button calls `startShareScreen`.